**We've outgrown QuickBooks and run NetSuite now. I assume month-end-prep only handles the smaller bookkeeping tools?**

That assumption is wrong. The month-end-prep skill in Anthropic's small-business plugin treats NetSuite as a ledger of record, meaning it can be the accounting system that holds the books being closed. The skill notes that NetSuite is common at the larger end of the small-business segment. For a NetSuite close, NetSuite reports and SuiteQL supply the two things the skill pulls from any ledger: the profit and loss statement (P&L) and the register. The mapping for NetSuite is in `reference/v2_sources.md`. If the NetSuite connector is missing, Claude asks for the month's P&L and transaction detail as two exports instead.